Someone who wants to handle schedules, shifts and team absences by talking to Claude can do so through a direct connection to their own Planday account. The integration that provides this is called Planday, and it appears in the Claude marketplace at claude.com. Its tagline there reads "Manage Planday scheduling", and it is offered on an early-access basis.